`holds records under` is the plural form of the Claude Code message `installed_plugins.json holds a record under "<id>" that this version of Claude Code cannot read`. Claude Code uses it when several plugin install records in the file are unreadable to the running version. A further variant covers the file as a whole: `installed_plugins.json is in a format (version <N>) that this version of Claude Code does not know` replaces the per-record wording when the file declares a format this version doesn't know.